**Q: I never gave my agent an AWS role, so I assumed the response would have nothing about who it runs as. Should my parser expect that field to be missing?**

No. `execution_identity` is always present on a Managed Agents agent object, including the one returned by the Claude API's beta `POST /v1/agents` endpoint (header `anthropic-beta: managed-agents-2026-04-01`). It names the execution principal for the agent's runs, meaning the identity they run as. When runs carry no customer-named principal, you receive the Anthropic-managed service account:

```json
{"type": "service_account"}
```

The other form is an AWS IAM role, which adds the role's ARN in `role_arn`:

```json
{"type": "aws_role", "role_arn": "..."}
```

Branch on `type`, and read `role_arn` only for `aws_role`.